`anthropic.BetaManagedAgentsAutoPolicyParam` is the Go SDK type that represents the `auto` permission policy of the Claude Managed Agents agent toolset, available from Go SDK 1.72.0 onward. A pointer to an empty value is assigned to `OfAuto` in the permission policy union, which in turn fills `PermissionPolicy` in the toolset's `DefaultConfig`. With `auto` in effect, a tool call can pause until it is approved or denied.

```go
DefaultConfig: anthropic.BetaManagedAgentsAgentToolsetDefaultConfigParams{
    PermissionPolicy: anthropic.BetaManagedAgentsAgentToolsetDefaultConfigParamsPermissionPolicyUnion{
        OfAuto: &anthropic.BetaManagedAgentsAutoPolicyParam{},
    },
},
```